A line cook has started and quit three tracking apps. Each one wanted him to rate his pain out of ten, enter the time and pick a cause, and he gave up within days.

Juno, an AI health assistant for people with chronic illness, removes that form. Its automatic symptom tracking is built with Claude Haiku, which reads the transcript of each conversation and extracts symptoms from it. If the cook mentions that his head hurts and wonders whether it's the coffee, Juno logs a headache with the time and a likely trigger. For severity, Juno learns each person's baseline way of speaking and infers how bad a day is from the words they use, scoring it on Juno's own severity scale. Juno works this way because structured logging is the kind of chore patients tend to abandon.